Sheet-music scans pile up in an orchestra's practice app, which uploads them for Claude to read. The developer builds a storage overview page and gives it read-only access, expecting it to see a list of uploads only. A test shows that it can fetch whole scans. This is how Claude Platform on AWS defines its Files IAM actions: `GetFile` authorizes `GET /v1/files/{id}` for metadata and also `GET /v1/files/{id}/content` for the bytes, so a read-only principal can download files. Listing is a separate action, `ListFiles`, for `GET /v1/files`, and it matches what the overview page was meant to do. The two write actions are `CreateFile` (`POST /v1/files`), which the uploader needs, and `DeleteFile` (`DELETE /v1/files/{id}`).